**Q: Claude for Manufacturing makes a point of pausing before it changes anything. So why can the morning report run overnight with nobody approving it?**

Because nothing in that run writes to a system of record. In Anthropic's Claude for Manufacturing plugin, skills are linked into sequences called chains. The daily-production-report skill is step 2 of Chain 3, "Morning plant pulse (scheduled)", and it follows `data-consolidate`, the skill that supplies the consolidated dataset it requires. Chain 3 is the only scheduled chain, and it is read-only throughout, which is why it needs no approval gate. The trigger for the overnight run belongs to the host, not the plugin.